**Mocking a budget pause in tests: what sequence should my fixture emit?**

*I'm writing unit tests for a Claude Managed Agents stream handler and want a realistic fake of a session reaching its budget. I assumed it was just one idle event.*

It's three kinds of events, in a fixed order:

1. `session.thread_status_idle`, once for each thread as it pauses, normally with `stop_reason: budget_reached`.
2. `session.usage`, holding the session's cumulative usage and tracked list cost.
3. `session.status_idle` with `stop_reason: budget_reached`.

Put nothing between the second and third, since the usage snapshot always comes immediately before that idle. A second fixture is worth adding: a thread whose final request both crosses the cap and finishes its turn reports `end_turn`, while the closing session event still says `budget_reached`.